Some cloud platforms can return a Claude refusal without the flag that code checks before continuing the partial response on another model. A plain truthiness test would treat that gap as a no and skip the continuation. The fallback credit retry (beta header `fallback-credit-2026-07-01`) should instead go ahead unless the value is explicitly `false`. The flag is `stop_details.fallback_has_prefill_claim`, and Python SDK code compares it like this:

```python
attempts = []
if token:
    if response.stop_details.fallback_has_prefill_claim is not False:
        attempts.append((continued_messages, token))
    attempts.append((messages, token))
```

Here `token` is the credit token and `continued_messages` is `messages` plus the partial assistant response.